**What to test in a command that calls MCP tools**

Empty results, maximum results, special characters and concurrent access are the edge cases worth running against a Claude Code plugin command that uses MCP (Model Context Protocol) tools. A second group targets errors, by leaving out authentication, passing invalid parameters and requesting resources that do not exist, then confirming the command handles each gracefully. The remaining group confirms success: the author puts test data in the external service and checks that a querying command returns it correctly. Anthropic's plugin-dev toolkit lists all three under "Test Scenarios" in its mcp-integration tool-usage guide.